A site reliability engineer has a nightly check that flags access groups with no roles attached. One morning it flags a group that she believes has several, and the value it read was blank instead of a list. The check reads `role_ids`, the read-only list of RBAC (role-based access control) Role IDs on the `anthropic_beta_rbac_group` resource of the Anthropic Terraform provider, which is in public beta.

For this attribute, `null` and an empty list are different results. A `null` value means role data was temporarily unavailable, so it tells her nothing about which roles the group has. A retry is needed to distinguish that case from an empty list. She should change the check so that it retries on `null` instead of reporting the group as having no roles.